Claude Models on Google Cloud (Google managed) separates Enterprise Frontier Safeguards (EFS, beta) traffic from other traffic at the level of the Google Cloud project. Claude Platform does this with a workspace instead. Since most EFS pages are written for Claude Platform, a platform on Google Cloud should keep in mind that its project fills the separating role that those pages give to a workspace.